# Design note: what a background subagent may do in Claude Code

A background subagent runs concurrently with the main Claude Code conversation, so Claude Code needs rules for tools, approvals and leftover processes while the user's attention is elsewhere.

**Tools.** The built-in tool set is narrower in the background than in the foreground. The exceptions are conversation forks and resumed foreground subagents, which don't get the reduced set.

**Permission prompts.** A tool call that needs approval is brought to the user. Claude Code raises the prompt in the main session and states which subagent is asking. Approval lets the subagent proceed. Pressing Esc refuses only that one tool call, and the subagent itself is not stopped.

**Scope of an answer.** A prompt that names one subagent can still change permissions for more than that subagent. If the user picks a choice that outlives the single call, such as a grant for the rest of the session, Claude Code applies it to the entire session, and the main conversation is covered too. A user who wants to allow just the action on screen should pick an answer limited to that call.

**Long-running commands.** The end of a subagent's turn need not be the end of everything it started. A background subagent can leave a background Bash or PowerShell command running after its turn is over. When that command exits, Claude Code notifies the subagent.